**Our plan is to launch Claude Managed Agents sessions uncapped and attach a budget later, only to the ones that look expensive. Workable?**

That design fails, because session budgets are create-only. Trying to add a budget to a session that was created without one returns a 400.

After creation, budget updates accept exactly two changes. You can change the cap on a session that already has one, or you can remove its budget. To get the flexibility you want, invert the plan: create every session with a generous budget, then lower the cap on the costly ones. The new cap must be strictly greater than the list cost (usage at public list rates) that the session has already consumed, and amounts are in cents, so `"500"` is $5.